**Is paging on the Claude Code usage report done with `offset` and `page_size`?**

Those aren't the names. Besides the required `starting_at` date, the Claude Code Analytics API (`/v1/organizations/usage_report/claude_code`) takes two optional query parameters for paging:

- `limit` is an integer giving the number of records per page. It defaults to 20 and can go up to 1000.
- `page` is a string holding an opaque cursor token, copied from the `next_page` field of the previous response.

Leave `page` out of the first request, because no cursor exists yet. This cURL call, authenticated with an Admin API key, asks for up to 500 records:

```bash
curl "https://api.anthropic.com/v1/organizations/usage_report/claude_code?starting_at=2025-09-08&limit=500" \
  -H "anthropic-version: 2026-10-21" \
  -H "x-api-key: $ANTHROPIC_ADMIN_KEY"
```